**Questions and answers: async tools and parallel tool use on the Claude API**

*If Claude calls three tools in one response, must all three be handled the same way?*
No. A response with several calls (parallel tool use) can mix async and ordinary calls. On a model that supports async tools, the application makes a call async by sending, as its first result, a `tool_result` with `status: "running"`. The other calls of that response get their answers in the same message.

*Suppose the three calls are to the memory tool, a custom `render_video` tool and the text editor tool. Which can be async?*
Only `render_video`. Memory and text editor are Anthropic-schema client tools, which can't be async. Calls to server tools, MCP connector tools and the wait tool are excluded too, as are calls that Claude's code made through programmatic tool calling.

*Can the ordinary results carry a `status`?*
Yes. The first result of any tool that the application runs can be `completed` or `failed`. A block can't hold both `status` and `is_error`, and a `failed` result needs non-empty text content.

*How does the video's outcome reach Claude?*
The application sends a late result: a further `tool_result` with the same `tool_use_id`. Meanwhile Claude can call the wait tool, which requests with running or late results must declare:

```json
{ "type": "wait_20261101", "name": "wait", "max_wait_seconds": 600 }
```

The API tells Claude the `max_wait_seconds` value but doesn't enforce it, so the application applies the limit.

*What if the async call is an approval or a check?*
While it runs, Claude can call a risky tool, such as a deploy or a payment, before the check has passed. The application's own code has to enforce that approval or check.